A help-desk technician, Amara, is configuring Claude Desktop by hand on a test laptop. She has chosen Vertex AI as the provider and entered the project, region and credentials, and she assumes that the job is finished.

One step remains for Claude Models on Google Cloud (Google managed): Claude Desktop needs a model in its list. In the configuration window under Developer → Configure Third-Party Inference…, she goes to **Models** and adds at least one **Model list** entry. The value is the publisher model ID of a model that is enabled in the Google Cloud project.

Models are enabled in Model Garden, the part of the Google Cloud console where each model has its own card with an Enable button. That is done once per project, usually by an admin, so Amara asks which Claude models were enabled and uses one of those IDs.